Replacing or deleting the logo of a live Linked billing app, part of the Claude Platform OAuth beta, begins on the **Appearance** tab in the Claude Console, where you upload a new image or remove the current one. A dialog box then opens. Backing out of it leaves the existing logo as it was. To go ahead with the new logo or the removal, click **Send to review**.